**Q: Can my service move our Slack channels onto the self-hosted runner pool that only certain members are allowed to use?**

Not through the API. Claude Tag calls a self-hosted runner pool that only some members may use a restricted pool, and an organization owner moves a channel or workspace onto or off one in claude.ai.

The Claude Tag API (beta, Claude Enterprise organizations only) returns `400` with `runner_pool_restricted` if you set `environment_id` to a restricted pool's ID. The block also works in the other direction: once a channel or workspace is on a restricted pool, changing or clearing its environment gets the same error. If the refused request also set the channel up, the code is `slack_channel_set_up_settings_refused`.